**A partner wants to embed our connector's permission screen in an iframe on their site for a smoother Claude sign-up. Any objection?**

Say no. In connector sign-up with Claude, a beta feature, other sites must not be able to show your permission screen in a frame. That screen is the page on your authorization server where a person allows an OAuth client, such as Claude, to access their account with you.

While you're there, check how the allow button is built. It should be a `POST` form covered by your cross-site request forgery (CSRF) protection, with a token tied to the session. Both measures, along with checking the displayed account's ID when the form is submitted, help make sure that the account the person sees is the one that connects.